**Q: I'm new to the Zoom plugin for Claude. Does it have anything that tells me which permission string goes with which Zoom API call?**

Yes. The Zoom plugin lives at `partner-built/zoom-plugin` in Anthropic's `knowledge-work-plugins` GitHub repository, and its OAuth skill includes a reference file for this:

```
partner-built/zoom-plugin/skills/oauth/references/granular-scopes.md
```

The file is titled "Granular OAuth Scopes." It is a set of tables grouped by Zoom product, and each row pairs an API endpoint with the granular OAuth scopes listed for it. List roles, for instance, is paired with `role:read:list_roles` and its suffixed variants. The file credits its content to Zoom's developer documentation at https://developers.zoom.us/docs/integrations/oauth-scopes-granular/.